**Q: How does a report from the marketing plugin's `/performance-report` command wrap up?**

It closes by looking ahead. The performance-report skill, part of the marketing plugin in Anthropic's knowledge-work-plugins GitHub repository, gives Claude a report structure of eight numbered parts, and the eighth and last is titled "Next Period Focus". That part holds three things: the top 3 priorities for the upcoming period, any tests or experiments to run, and targets for key metrics. It comes directly after the recommendations, which are the seventh part, so a reader moves from the prioritized list of actions to a short plan for the period ahead.